**Claude Code versions that SSH hosts needed, December 2026**

Three Claude Desktop releases each raised the Claude Code version required on SSH hosts for Code sessions:

- v19.39161.1 (2026-12-17): Claude Code 2.1.352 and the SSH helper version beginning with b1ed95ffed62
- v19.39161.4 (2026-12-18): Claude Code 2.1.353, same helper
- v19.39161.7 (2026-12-21): Claude Code 2.1.354, same helper

The requirement mattered to administrators who install these on SSH hosts themselves or serve them from their own mirror. They had to add the new version before computers updated; otherwise sessions on those hosts might not start.